Who decides depends on the type of question when the Model Context Protocol's (MCP) infrastructure group considers its own work. Routine maintenance of infrastructure that the group owns goes to infrastructure maintainers, within agreed policy. In-scope design of infrastructure and automation needs the group's consensus. Priorities, meeting logistics and scheduling are left to the Leads, who act autonomously. These are decision rights of the MCP Infrastructure Working Group.